For data protection clauses, the `/review-contract` skill in Anthropic's legal plugin has Claude check whether a Data Processing Agreement/Addendum (DPA) is required and how the parties are classified as data controller or data processor. Its checklist also includes sub-processor rights and notification obligations, obligations to delete or return data on termination, data security requirements and audit rights, and purpose limitation for data processing.